Resource IDs and secrets are handled by different steps in the road trip planner quickstart for Claude Managed Agents. Secrets are the one thing `ant apply` leaves alone, so the National Park Service and Windy keys enter the vault as credentials in a later part of `setup.sh`. IDs are written by `ant apply` to a file the app reads, which the README says to commit in your own project, although the quickstarts repository ignores it because each reader creates separate resources. That file is `claude-lock.json`.